**Write access and read-only access live in separate Bundle fields**

To decide whether a repository is writable or read-only for a Bundle, the Claude Tag API looks at which of two lists names it. Moving existing access up or down through one list alone gets a `400` refusal, so send both lists for that kind of change. Writable repositories go in `repositories` (C#, Go: `Repositories`). Read-only ones go in `read_only_repositories`, which appears as `readOnlyRepositories` in Java and PHP and as `ReadOnlyRepositories` in C# and Go. This API is in beta and is limited to Claude Enterprise organizations.